A note in `claude plugin list` that closes with `Nothing needs doing about these copies.` can be left alone, even when it shows up on every run. Claude Code repeats it for as long as a copy of removed, unusable plugin install records remains next to `installed_plugins.json`. Those copies are not read again by Claude Code, and the `cleanupPeriodDays` schedule ages them out. Their file names follow the pattern `installed_plugins.set-aside.<date>.<hash>.json`.